An IT administrator at an architecture studio is asked to approve a new Claude plugin for reading project documents. Her practical question comes before any parsing: what does it offer for getting files in and keeping them organized?

The LlamaParse plugin for Claude, which connects Claude to the LlamaParse service, includes seven tools named for uploads, directories, and projects. Two are upload tools, `getUploadUrl` and `uploadFileByUrl`. Four are directory tools: `createDirectory`, `addFilesToDirectory`, `listDirectories`, and `listDirectory`. The last is the project tool `getUserProjects`.

She takes care with two similar names, because `listDirectories` (plural) and `listDirectory` (singular) are separate tools. Her approval note also records that the plugin requires a LlamaParse account.